**Exports of Claude for M365 add-in data contain credentials**

An export of a user's Claude for M365 add-in data copies local storage, so it includes sign-in credentials alongside conversation text. Treat the export folder as a secret. Deleting just the local storage folder inside it does not strip out every credential, because the export also contains the connector tokens from the `claude-mcp-gateways` store. A rebuilt machine has to sign in again regardless.